**Choosing a skill in the Radix Underwriting plugin**

The Radix Underwriting plugin for Claude has four skills, each answering a different question about a Radix deal (a property's record in Radix). The starting material and the question decide which one fits.

**No deal exists yet, but there is paperwork.** Use create-deal-from-docs. It accepts an offering memorandum (OM), a flyer, a broker's teaser or email, a property website, or simply a rent roll and/or a T12, and from that input it creates the deal and fills it in. (A rent roll lists units, leases and rents; a T12 covers the trailing twelve months of operations.)

**The question is how operating expenses compare with similar deals.** Use expense-benchmark. It sets the deal's operating expenses against the 10 closest comparable deals found in the same account. Matching relies on year built, building type, asset class and quality, and after those on market and size.

**The question is how full the property will be soon.** Use occupancy-forecast. Starting from the deal's latest rent roll, it looks ahead 30, 60 and 90 days and counts committed changes only, such as signed future leases and notices to vacate.

**The question is what has moved between two dates.** Use rent-roll-compare. It needs two rent rolls for one deal, each with its own as-of date, and it reports the differences, among them occupancy, move-ins and move-outs, and concessions.